**The Claude Tag setting that generic code mishandles**

Code that treats all six Claude Tag settings alike will go wrong on one of them. That setting has no stored value at the workspace level, offers no way to clear a value once a channel stores it, and changes whenever a person chooses differently in Slack or claude.ai. It appears in claude.ai as **How Claude participates**. In the beta Claude Tag API for Claude Enterprise organizations, its name is `reply_mode` (`replyMode` in Java and PHP, `ReplyMode` in C# and Go).